Writing a script to a file, viewing it, editing it, and running shell commands can all happen inside one Claude API request. These actions fall into two groups, file operations (create, view, edit, including writing code) and Bash commands (shell commands for system operations), and Claude is free to combine them. Both come automatically with a single addition to the request: the code execution tool.